**Q: Before I change anything, can I see the installation settings that one of our organization's plugins has? I'm writing Go.**

Yes. The Anthropic Go SDK has the beta method `client.Beta.Organization.Plugins.InstallationSettings.List`. Pass it a context, the plugin ID string and `anthropic.BetaOrganizationPluginInstallationSettingListParams`. It calls GET /v1/organizations/plugins/{plugin_id}/installation_settings and returns a cursor-paginated page, `*pagination.PageCursor[anthropic.BetaPluginInstallationSetting]`, plus an error.

`List` takes the plugin ID as its positional string. Its siblings `Update` and `Remove` on `InstallationSettings` differ, since they take a target in that position.

```go
var params anthropic.BetaOrganizationPluginInstallationSettingListParams
page, err := client.Beta.Organization.Plugins.InstallationSettings.List(ctx, pluginID, params)
```